The related-skills-surfacer is a skill of the Legal Builder Hub plugin in Anthropic's claude-for-legal GitHub repository. Its work is not confined to the hub: it runs inside other plugins. While the user is doing a task there, it checks whether the community has a relevant skill, meaning a third-party legal skill of the kind the hub finds and installs.